**Briefing: the TeamCity CLI plugin for Claude**

TeamCity CLI is a plugin listed in the Claude plugin marketplace on claude.com. Its listing describes it as an "Agent skill for interacting with TeamCity CI/CD using the teamcity CLI."

That description names three things. The form of the plugin is an agent skill, meaning an added capability for Claude when it carries out tasks. The system it targets is TeamCity CI/CD, where CI/CD is the usual abbreviation for continuous integration and continuous delivery, the automated building and shipping of software. The means of access is the `teamcity` CLI, a command-line interface, which is a tool operated through typed commands.

According to the marketplace listing, the plugin enables Claude to do the following in TeamCity:

- Explore builds.
- View logs.
- Start jobs.
- Manage queues.
- Manage agents.

The listing closes this series with "and more," so the five named tasks are presented as a partial account of what the skill covers. Two of them, exploring builds and viewing logs, concern looking at what TeamCity holds. The other three, starting jobs, managing queues and managing agents, concern acting on the system.

The word "agent" appears twice in the description with different meanings. In "agent skill" it describes the kind of plugin, while the agents that Claude can manage are part of TeamCity, named alongside its builds, logs, jobs and queues.